A cinema manager's scheduling tool builds the weekly staff rota around showtimes and days off. On Claude Haiku 4.5, the developer gave the model a fixed allowance of tokens to think with and raised it for holiday weeks. Pointed at Claude Haiku 5.5, the same request fails.

That fixed allowance is manual extended thinking, configured through `budget_tokens`. Claude Haiku 5.5 doesn't support it and returns an error, so this is a breaking change.

Adaptive thinking replaces it. Claude Haiku 5.5 determines when and how much to think, and since adaptive thinking is on by default, the developer can take `budget_tokens` out of the request without adding a switch to enable thinking. For influence over hard weeks versus easy ones, the optional `effort` parameter trades response quality against speed and cost. Thinking tokens count toward `max_tokens`, so that value needs enough room.